`adaptive` is the `thinking` type that allows the `block_binding` object on every Claude model that runs the thinking-block check of preserved thinking. The Claude API accepts `block_binding`, which is sent together with a beta header, wherever the request's `thinking` type allows it. A harness that switches models mid-conversation can therefore leave the header and the object in place, provided that requests to models running the check use the `adaptive` type.